**Q: If I disconnect an app in Claude's Settings, that shuts down my Android widget's scheduled task and wipes everything it collected, right?**

Only partly. Disconnecting the app makes a custom Claude for Android widget that uses it lose its saved data. The same happens to a widget whose scheduled task was set up to read that app.

The task itself keeps running after the disconnect, though, and you can stop it by deleting it under Scheduled. Also, data that the task took from your other connected apps can stay until you delete the widget. Custom home screen widgets are in beta on the Pro, Max, and Ultra plans.